A support lead, Noor, fetches the transcript of a Claude session that ended twenty minutes ago. The last few turns are empty, so she adds a loop that waits until the text shows up. That loop could wait forever.

On the Compliance API's Retrieve local session messages endpoint (`GET /v1/compliance/apps/sessions/local/{local_session_id}/messages`), those turns have `provenance.type` `content_unavailable` with the reason `not_yet_available`. This means the turn was recorded less than about four hours ago and storage did not return its content, for example because it has not arrived yet.

Arrival is not guaranteed. A later read may return the content, or it may return a different reason, and a turn still missing after about four hours reads `not_captured`. Noor's loop should stop once the content appears or the reason changes, and each recheck should read the session again from its first page.